`include_inherited` is an optional Boolean on the `anthropic_beta_claude_tag_slack_workspace` data source in the Anthropic Terraform provider. Set to `true`, it makes `settings` hold what applies in the Slack workspace once the organization's Slack defaults are taken into account, and every member of `sources` then names the level a value comes from. Set to `false` or left out, it makes `settings` hold what the workspace itself stores.

```hcl
data "anthropic_beta_claude_tag_slack_workspace" "main" {
  id                = var.workspace_id
  include_inherited = true
}
```